The `/cost` command in Claude Code shows the current session's token and dollar usage under API billing. It is useful to people signed in with an API key, who have no usage cap and are charged for what they use. Their Console or cloud-provider dashboard is the other place to check when spend is a concern. Unexpectedly high numbers almost always trace back to very long sessions that were never cleared with `/clear`.